An events coordinator hears colleagues praise a coding assistant that runs in a terminal. She has never opened a terminal, cannot see what the tool has to do with her job, and wonders how anyone in her position gets started.

Austin Lau, a growth marketer at Anthropic, began in the same place with Claude Code, according to Anthropic's January 2026 article about him. He had never written a line of code, and when the product first launched he had to Google how to open a terminal. "As a marketer, it just didn't really click—the use case wasn't obvious to me yet," he said. His way in was a written guide: an Anthropic colleague had posted instructions in the company's Slack workspace on installing Claude Code as a non-technical employee, and Lau decided to follow them.